A desktop engineer at a transportation agency opens a blank configuration profile for Claude Desktop and wonders how many settings he must fill in before laptops can reach Claude for Government. He expects to list models and credentials.

The fleet profile needs only these keys:

| Key | Value | Purpose |
| - | - | - |
| `bootstrapUrl` | `https://<claude-for-government-host>/gateway-api/user/bootstrap` | Points the app at Claude for Government |
| `disableDeploymentModeChooser` | `true` | Hides the claude.ai sign-in option |
| `deploymentMode` | `3p` | Keeps the app on Claude for Government |

The first two are required, and `deploymentMode` is required on Claude Desktop 4.16336.0 or later. He replaces the placeholder with the host exactly as it was provided to his agency. No other keys are needed to connect the app, because Claude for Government supplies everything else per user after sign-in. An agency that distributes Claude Desktop updates itself adds one more key, `disableAutoUpdates`, in the macOS or Windows profile.